**Q: Nightly job: one prompt to a Claude Agent SDK agent, get the result, done. Do I need to stand up a web server for that?**

No server is needed. This is the ephemeral session pattern, pattern 1 in the Claude Agent SDK hosting guide: one prompt, one process, exit. The Claude Cookbook's "Hosting your agent" notebook, which deploys a Python research agent, calls it tier 1a. You run the agent's container from cron or from a queue worker, on any host. The notebook's HTTP server, `server.py`, is for the other shape, long-running and hybrid sessions, where conversation state is held or rehydrated across turns.